Anthropic's general guidance on Enterprise Frontier Safeguards (EFS), the feature that keeps retained prompts and responses in customer-controlled storage, is written for Claude Platform. A platform serving end customers through Amazon Bedrock adjusts it. An EFS workspace becomes the end customer's Bedrock project, and a workspace without EFS becomes requests with no project. Storage is set up through AWS. Safety Cases, which flag possible misuse, come only as files, and alerts for them use S3 event notifications.